**Q: New to the Claude API here. Can someone show the smallest curl command that submits a batch?**

This creates a Message Batch containing one request, using the Message Batches API:

```bash
curl https://api.anthropic.com/v1/messages/batches \
    -H 'Content-Type: application/json' \
    -H 'anthropic-version: 2026-10-21' \
    -H "Authorization: Bearer $ANTHROPIC_API_KEY" \
    -d '{
          "requests": [
            {
              "custom_id": "my-custom-id-1",
              "params": {
                "max_tokens": 1024,
                "messages": [
                  {
                    "content": "Hello, world",
                    "role": "user"
                  }
                ],
                "model": "claude-opus-5-5"
              }
            }
          ]
        }'
```

Each entry of the `requests` array pairs two things. The `custom_id` is a label you pick, unique within the batch, for matching results to requests later. The `params` object holds Messages API creation parameters, here `model`, `max_tokens` and `messages`. To batch more work, add further entries; the array accepts from 1 to 100000 items.